**Q: I'd like people to see their own camera in my Windows app built on the Zoom Video SDK. How does the Zoom plugin's rendering example find "me" and show that feed?**

The example, from anthropics/knowledge-work-plugins, does this in `VideoCanvasManager::SubscribeToSelf()`. It asks the SDK object for the session with `m_sdk->getSessionInfo()`, then asks the session for the local user with `session->getMyself()`. If either pointer is null, the method returns early. A self video window is created only when none exists yet. The method then subscribes the local user's canvas, the object through which the SDK renders video, to that window with `subscribeWithView`, and finishes by calling `UpdateLayout()` to position the windows.

```cpp
IZoomVideoSDKSession* session = m_sdk->getSessionInfo();
if (!session) return;

IZoomVideoSDKUser* myself = session->getMyself();
if (!myself) return;

if (!m_selfVideoWindow) {
    m_selfVideoWindow = CreateVideoWindow();
}

m_selfCanvas = myself->GetVideoCanvas();
```